The Admin API offers four operations on the members of a Claude Enterprise organization, in a beta that Anthropic announced on July 14, 2026. It can list the members, find one member by email address, change a role, or remove someone. Requests about members work without a beta header, even though the feature is in beta.